A law school clinic needs one shared place that records what is due on every case, so that a student or supervisor can log a new date, check what falls due this week, pull a report, or change an existing entry. In Anthropic's claude-for-legal repository on GitHub, that central operational record is kept by a skill in the legal-clinic plugin named `deadlines`, which users run by typing `/deadlines` or its fuller form `/legal-clinic:deadlines`.